The Asana developer console, at https://app.asana.com/0/my-apps, is where setup begins for connecting Claude Code to Asana's V2 MCP server. There the user creates a new app, a step that is needed only once. Under **OAuth**, the app must be given this exact Redirect URL:

```
http://localhost:8080/callback
```

The user then copies the app's Client ID and Client Secret. These instructions make up Step 1 of what the Asana plugin's `/asana-setup` command prints.